A genealogy app has Claude read lengthy transcriptions of old parish records, and the team wants that content in its traces. Their monitoring tool documents a size ceiling for what it accepts, and the developer worries that large spans will exceed it.

A Claude OpenTelemetry destination has a setting for this: **Maximum content size in MB**, the most content that the Claude API sends in each span. It is optional, and it appears under **Advanced** in the **Traces** section when **Span content** is set to **Full content**.

The Claude Console fills in a value based on the **Provider** selected, so the developer should compare that number with what the observability platform accepts and change it to fit. Clearing the field tells the API to send as much as it allows.